`./agents/setup.sh` provisions the Sentry triage Managed Agents quickstart and requires ant 2.0 or later, `jq` and `uv`. It first records the organization and project slugs in the ignored file `sentry-config.json`. It then runs:

```
ant apply --yes agents environments vaults
```

That command creates the agent, environment and vault and records their IDs in `claude-lock.json`. Last, if the vault has no credential for `https://mcp.sentry.dev/mcp`, the script runs `oauth_setup.py`.